The backend of a hotel concierge bot routes simple requests to Claude Haiku 4.5 and harder ones to Claude Opus 4.7. Guests occasionally ask about medicine amounts for a sick child, and the developer hopes one pasted paragraph can serve both routes.

It takes two. The medication dosing block, a system prompt snippet in `<medical_guidance>` tags that has Claude take a child's over-the-counter dose from the product's label, is written per model. One version is shared by nine models: Claude Fable 5.1, Claude Fable 5, Claude Opus 5.5, Claude Opus 5, Claude Opus 4.8, Claude Opus 4.7, Claude Opus 4.6, Claude Sonnet 5.5 and Claude Sonnet 5. Claude Sonnet 5.6, Claude Haiku 5.5, Claude Sonnet 4.6 and Claude Haiku 4.5 each have their own.

The Claude Opus 4.7 route therefore gets the shared block and the Claude Haiku 4.5 route gets its dedicated one, each copied exactly as written.